`/wp-repo-standard:adopt` is the adopt command of WP Repo Standard, a plugin in the Claude marketplace. It works on a WordPress plugin or theme repo that already exists and brings it up to the wordpress-plugin-boilerplate standard. The plugin's listing says that adopt adds, among other things, ignore files, automatic versioned releases and a deploy workflow with an on/off switch.